How high can effort go with thinking off? On Claude Opus 5, Claude Sonnet 5.5, and Claude Haiku 5.5, the limit in the Claude API is `high`. That holds for `"disabled"` on Claude Opus 5 and Claude Haiku 5.5, and for `"between_tools"` on Claude Sonnet 5.5. A task that calls for `xhigh` or `max` therefore cannot keep thinking off. The simplest edit is to delete the `thinking` field, as below. Either that omission or an explicit `{"type": "adaptive"}` gives adaptive thinking.

```json
{
  "output_config": {"effort": "xhigh"}
}
```